Using `fallbacks`, the Claude API's beta parameter for server-side refusal fallbacks, can put two models' work on the bill for one call. A mid-stream decline, where the first model refuses after output has begun, is billed at normal rates. The rescue, meaning the re-run on the fallback model, is billed at the fallback model's own rates, and cache repricing is applied automatically. With `claude-fable-5-2` falling back to `claude-opus-4-8`, the rescue is charged at `claude-opus-4-8` rates. A decline before any output is covered separately under "How refusals are billed" in Anthropic's documentation.